**When `success` is enough for an encryption key**

Two conditions let you stop checking a customer-managed encryption key after it validates with `success`: no event arrived for that key, and your Messages API requests aren't failing. You reach this result by listing all of your organization's keys and validating them one by one. That procedure is the catch-up for encryption key events, such as `external_key.failed`, in organization webhooks, which are in beta on the Claude API and can lose events without notice.